**Q: Who sets "internal use" versus "customer use" for an organization in EFS: us or Anthropic?**

That depends on the platform where you run Claude. For Enterprise Frontier Safeguards (EFS, in beta), the setting is handled in two ways:

| Platform | How the use gets set |
| --- | --- |
| Claude Platform | You answer the setup prompts in the Verification Portal |
| Claude Platform on AWS | Your account team or support sets it when you ask |
| Claude Models on Google Cloud (Anthropic managed) | Your account team or support sets it when you ask |

On the last two platforms, the portal never asks how the organization is used, so you have to make the request. On Claude Platform, answer carefully: once you select **Customer use**, your company can't undo it on its own.